An IT administrator at a regional museum, Tomás, gets a message from the education department: they want to draft exhibit descriptions with Claude, and the museum has decided to reach it through Amazon Bedrock. He assumes that someone has to grant permission, so he begins writing an email asking who can switch the models on.

The email is not how this works. Access to Claude models in Amazon Bedrock is obtained by making a request for Claude model access, and that request is made inside the Amazon Bedrock console. Tomás should therefore set the draft aside, visit the Amazon Bedrock console, and request access to the Claude models there. If he wants guidance on each stage, the Claude Help Center article "How do I get access to Claude in Amazon Bedrock?" links to a blog post with a step-by-step walkthrough of the request.